**`BetaGoogleManagedStorageRegionActive`**

`BetaGoogleManagedStorageRegionActive` is the region status with `type: "active"` under the customer-owned storage control of the Claude API's Google-managed data controls, a beta feature for Claude on Google Cloud's Agent Platform. It means that the Cloud Storage bucket configured for the region passed verification and that the region applies it. Besides `type`, the object has `effective_bucket` (the bucket that the region applies now), `failed_checks` (failures from the latest reported daily verification) and the string `validated_at`.